**Q: I was told the only way to get Covered Models in Claude Code is to spin up a second organization without zero data retention. Is that really necessary on our HIPAA-ready Enterprise plan?**

It isn't. On a HIPAA-ready Claude Enterprise plan, the Primary Owner can apply the HIPAA configuration to Claude Code (local mode) and Cowork (local mode) instead of creating a separate organization without zero data retention (ZDR). Order matters here: your Anthropic account team turns the option on first, and the Primary Owner applies it afterward. With the configuration on both products and without ZDR for Claude Code, members can use Covered Models such as Claude Fable 5, which require 30-day retention, under Anthropic's Business Associate Agreement (BAA).